A Zoom Cobrowse SDK session involves two roles, according to the get-started guide in the Zoom plugin for Claude. The first is the customer, identified by `role_type=1`, who integrates the SDK into their website. The second is the agent, identified by `role_type=2`, who interacts with the customer through an embedded iframe. Each participant in a session takes one of these two roles.